A freelance developer who maintains a small online booking app already writes code with Claude Code, Anthropic's coding tool, and wonders whether it can also look for security holes in her app. The answer came in an Anthropic changelog entry dated Jul 22, 2026, titled "Vulnerability scanning in Claude Code." It announced that Claude Security now ran in Claude Code as a beta plugin. According to the entry, the plugin finds vulnerabilities, verifies them, and then drafts patches for the user to apply. The entry's illustration showed the `/claude-security` command finding a verified SQL injection, an attack that slips database commands into input, and writing a patch. For the developer, the work has three parts: finding, verifying and drafting, with the final step of applying left to her.